**Not every token-hygiene step lowers the bill**

A developer working through ways to trim tokens on Claude Platform might expect each one to save money. Anthropic's internal measurements found a case where that didn't hold: one lever made no difference over a long run and was a net expense over a short one. That lever is context editing, and it should not be treated as a guaranteed saving even though token hygiene counts among the free wins.